**Q: How is "What to tinker with" organized in the agent-sdk-workshop agent README template? Just one list of ideas?**

It's split into three subsections. In the anthropics/agent-sdk-workshop repository, the template for documenting a new agent lays them out as follows:

```markdown
## What to tinker with

### Component selection
### The system prompt
### Good test prompts
```

"Component selection" holds experiments with adding a sub-agent or removing a tool category. Under "The system prompt" you list specific things to tune in the agent's system prompt, each with a question about the effect. "Good test prompts" collects prompts to run against the agent: the default task, a variation that tests a different path, an easy one and a hard one.